**The `app.kubernetes.io/component=gateway` label in Helm diagnostics**

The label `app.kubernetes.io/component=gateway` selects the pods that diagnostic commands read on a Helm install of a Claude Enterprise MCP tunnel. Commands run in the `mcp-tunnel` namespace, and `-c` chooses which log to print: `tunnel-client` or `mcp-proxy`.

```bash
kubectl -n mcp-tunnel logs -l app.kubernetes.io/component=gateway -c mcp-proxy --prefix --tail=-1 --since=15m
```

An install that was given another name uses that name wherever `mcp-tunnel` appears, in every step and command, including those on linked troubleshooting pages. Research preview tunnels need release 3.0.0 or later for these commands to apply.